**Onboarding memo: caching conventions for our travel booking agent**

Welcome to the team. Our agent runs on the Claude API, operates a legacy desktop booking system through the computer use toolset and looks up schedules on the web. We rely on prompt caching, which lets a request read its unchanged prefix (`tools`, then `system`, then `messages`) from cache. Three conventions protect our hit rate.

**Where the breakpoint goes.** A breakpoint is a `cache_control: {"type": "ephemeral"}` marker. For computer use, set it on the toolset entry, and it takes its place after the toolset's definition. Do not nest it in a member's `configs` entry. The API does not accept it there, since the toolset's members load as one definition. An `mcp_toolset` entry is marked in the same way, on the entry itself.

**What carries over to the web portal project.** That project uses the browser use toolset, and you can reuse what you learn here unchanged. Both toolsets take the marker on the toolset entry, and in both the messages cache is affected by whether screenshots are present.

**How tools may change during a conversation.** We treat two kinds of change differently:

- Enabling or disabling web search or web fetch invalidates the system and messages caches. Decide on these tools when the conversation starts and leave the setting alone.
- Tools discovered through tool search preserve the prefix cache. Seldom-used tools, such as seat upgrades and visa lookups, are deferred with `defer_loading` and found that way.

One more caution applies to models with preserved thinking. Adding the web search tool mid-conversation invalidates later thinking blocks, and sending them back can return a 400 error. To avoid it, change tools or instructions by appending a message.